The Zoom plugin for Claude has a Flutter troubleshooting guide that addresses contradictory status in the UI during Zoom Video SDK initialization. Its example is success text being treated as a failure. In that situation, the guide says to normalize the app's success checks against two things, the SDK constants and the returned success strings.